# Code review: a first `managed-settings.json` for Claude Code

A platform team moving from Claude Console to Claude Enterprise submitted this draft of its managed settings, the Claude Code policy that developers cannot override.

```json
{
  "permissions": {
    "deny": ["Bash(curl:*)", "Read(.env)"],
    "allow": ["Bash(npm run test:*)"],
    "ask": ["Bash(rm:*)"]
  },
  "forceLoginOrgUUID": "<enterprise-org-uuid>",
  "allowedMcpServers": [{"serverName": "github"}],
  "deniedMcpServers": [{"serverName": "filesystem"}]
}
```

**Permissions.** The three lists are used correctly. `permissions.deny` blocks tools or commands across the org, `permissions.allow` explicitly permits trusted commands, and `permissions.ask` makes the user approve each time. One gap remains: this draft does not prevent `--dangerously-skip-permissions`. Add `"disableBypassPermissionsMode": "disable"` inside `permissions`.

**Login.** `forceLoginOrgUUID` takes either one org UUID or an array, and login to any other org is blocked. The single value used here has an extra benefit, because it auto-selects that org at login. I recommend adding `"forceLoginMethod": "claudeai"` so that users skip the account-type chooser. Its accepted values are `claudeai`, `console` and `gateway`. This suggestion is not blocking, since the org restriction applies without it.

**MCP servers.** `allowedMcpServers` admits only approved servers, and entries can match by name, command or URL pattern. `deniedMcpServers` blocks specific ones. If the managed allowlist should be the only one that counts, add `"allowManagedMcpServersOnly": true`. Deny lists will still merge from all sources after that change.